After each compile, Hana, a build engineer at a small language school's software team, drags Zoom's library files by hand into the folder where the finished Windows program lands. She would like Visual Studio to do that chore.

The SDK wrappers guide in the Zoom plugin for Claude (`anthropics/knowledge-work-plugins`) handles it with a post-build event, a command that runs after the build, in the Windows .NET solution:

```batch
REM Copy SDK DLLs to output directory
xcopy /Y "$(SolutionDir)sdk\x64\bin\*.dll" "$(OutDir)"
```

The command takes every `.dll` in `sdk\x64\bin` under the solution directory, which is where the guide's project layout keeps the Zoom SDK's runtime DLLs, and copies them to the output directory. These are the native files in the dependency chain: the C# app references `ZoomVideoSDK.Wrapper.dll`, and that wrapper loads `videosdk.dll` and its dependencies dynamically at runtime.